Giving a Claude Managed Agent its tools and permission policies, its xlsx/docx/pptx/pdf or custom skills, or a coordinator with a roster of agents takes no separate API call in the launch-your-agent skill's mapping. These are set as `tools[]`, `skills[]` and `multiagent` in `agent.json`, with `multiagent` included only when earned, and they are sent along with the name, model and system prompt. Any later update produces a new version of the agent. The call that carries all of this is agent creation:

```
POST /v1/agents
```